# Decision guide: where new text goes in a running Claude conversation

On Claude models with preserved thinking (Fable 5.2 and 5.1, Mythos 5.2 and 5.1, Opus 5.6 and 5.5, Sonnet 5.6 and 5.5, Haiku 5.5), edits to earlier content can invalidate Claude's thinking, so new text in a Claude API conversation is appended. The right location depends on the kind of text. System messages (`role: "system"`) require a model that accepts them, and Claude treats them as operator input.

| Text to send | Where it goes |
|---|---|
| A new operator instruction | A system message, with the top-level system prompt unchanged |
| A reminder for a single turn | A system message that clears itself |
| Words the user types during a tool loop | The user message |
| A new date, branch or similar value | Its own text block in the outgoing user message, after any tool results |
| An instruction file only the operator controls | A system message |
| A file the user expects Claude to follow | A user message is allowed |
| Editable text the user wouldn't expect Claude to trust | Only a `tool_result` block |

An updated value is stated only when it changes and then stays, while `system` and the first message are built once and resent as they were. An operator-only instruction file is loaded one time, and each revision is appended.

The last row guards against indirect prompt injection. It covers stored memory and files like `AGENTS.md` or `CLAUDE.md` that others can edit, whenever the user wouldn't expect Claude to trust them. Even the first version belongs in a `tool_result`. It stays out of system messages, user message text and, in new conversations, `system`.

One ordering rule is specific to Claude Sonnet 5.6. If a question asks for only a number, the instruction precedes the question in the user message, or that model might miscalculate.